`error.reason` drives the Zoom plugin's example error handler for the Zoom Video SDK for Web. The handler places `client.join()` in a try/catch block and tests the reason for three substrings. A match on 'signature' regenerates the signature and retries, 'Session' shows "Waiting for host..." and polls, and 'Permission' guides the user to enable permissions.

```javascript
try {
  await client.join(topic, signature, userName, password);
} catch (error) {
  if (error.reason?.includes('signature')) {
    // Regenerate signature and retry
  } else if (error.reason?.includes('Session')) {
    // Show "Waiting for host..." and poll
  } else if (error.reason?.includes('Permission')) {
    // Guide user to enable permissions
  }
  console.error('Join failed:', error);
}
```